A code review, a generated report and a database migration call for different amounts of detail when Claude is instructed. Prose steps suit the review, a script with parameters or pseudocode suits the report, and an exact script with few or no parameters suits the migration. What separates them is the fragility and variability of each task. In Agent Skill authoring, these three levels of specificity are called high, medium and low degrees of freedom, in that order.